**Trimming replies in code**

Kofi maintains a bus-tracking app that shows service alerts in a narrow banner. Claude writes the alerts through Claude Platform, and Kofi has added code that chops long replies and strips out stray symbols, sometimes cutting a sentence in half.

He can state the shape he needs in the prompt's output format part. Output format tells Claude what the reply looks like, such as its length and whether it can use Markdown, the syntax that marks bold text with asterisks and lists with hyphens. It answers a colleague's natural questions: "How long should it be? Can it have bold text or a list?"

Kofi writes it as instructions and adds the reasons:

```
Write one sentence, because the banner has room for only a short line.
Use plain text with no bold text or lists, because the banner can't
display Markdown.
```